A developer is prototyping a recipe-planning assistant and has run dozens of test conversations through Anthropic's hosted agent service. She assumed they would vanish when each run ended, and is now wondering why last week's transcripts are still there.

That is how Claude Managed Agents (beta) is designed. A session, meaning a running agent instance working on a task, is a stateful resource, and its transcript persists until you delete it. To clear out her tests, she deletes the sessions through the API, and separately deletes any files she uploaded.

Because conversation history, sandbox state and outputs are stored server-side, Managed Agents isn't eligible for Zero Data Retention (ZDR). The one exception is self-hosted Managed Agents under Legacy ZDR. That refers to running the whole service on your own infrastructure, where you store the data yourself.